**I've only got a couple of minutes. Can I get the legal-builder-hub plugin usable that fast?**

Yes. The cold-start interview, which is the first-run setup for the `legal-builder-hub` plugin in Anthropic's claude-for-legal repository, has a quick option that takes about 2 minutes. It collects two things from you: your role and your practice area or areas. For the rest it applies working defaults, covering the registry watchlist, the update cadence and an allowlist that is permissive by default. The allowlist is what gates which community skills get installed, so keep in mind that the quick route starts it out permissive. You can move up to the full interview whenever you like with `/legal-builder-hub:cold-start-interview --full`.